**When does `anthropic-version` matter for the plugin endpoints?**

It matters for requests that do not send the `ce-plugins-2026-09-01` beta. In the Claude Enterprise Plugins API, such a request returns `400` if its `anthropic-version` header is missing or invalid.

A request without that beta also returns `400` in three more cases:

- It sends a beta that the API does not recognize.
- It sends a beta that your organization does not have access to.
- It sends two betas that conflict.

If a shared HTTP client attaches betas meant for other calls, check them when a plugin request without `ce-plugins-2026-09-01` fails with `400`.